**Getting the Claude Agent SDK into a Python project**

A developer who wants to work with Claude Agent from Python should first confirm the interpreter version, because 3.10 is the minimum. With a suitable interpreter in place, one pip command adds the library, which is the Claude Agent SDK for Python:

```bash
pip install claude-agent-sdk
```

Source files then refer to it as `claude_agent_sdk`, spelled with underscores rather than the hyphens typed at the pip prompt, as in `from claude_agent_sdk import ClaudeAgentOptions`.